Tomasz is new to keeping the books for his uncle's roofing firm. Payday has passed, and he needs to know which costs to record against the business and where each number comes from.

The Books Sync reference in the payroll-prep skill of Anthropic's small-business plugin lists the components of a standard payroll journal entry, the ledger record of a pay run. Two of them are debits:

| Account | Side | Comes from |
|---|---|---|
| Wages expense (or job cost) | Debit | Gross wages by person, allocated |
| Employer payroll tax expense | Debit | Employer share only |

Tomasz starts from each roofer's gross wages, allocated, and debits wages expense or job cost. He then debits employer payroll tax expense with only the employer's share. Tax withheld from employees doesn't belong on that line; it appears as a credit to payroll liabilities. The whole entry must balance.